**Decision guide: which nf-core/sarek calling mode fits the data?**

The nf-core/sarek reference in Anthropic's Bio-Research plugin (part of the nextflow-development skill, written for sarek version 3.7.1) shows four variant-calling modes. The germline, somatic and exome commands open identically and differ only in the flags that follow `--genome GRCh38`.

**One sample, germline variants?** Use GATK HaplotypeCaller with `snpeff` functional annotation.

```bash
nextflow run nf-core/sarek -r 3.7.1 -profile docker \
    --input samplesheet.csv --outdir results --genome GRCh38 \
    --tools haplotypecaller,snpeff
```

**A tumor-normal pair, somatic variants?** Keep `-profile docker --input samplesheet.csv --outdir results --genome GRCh38` and change the tool list to GATK Mutect2, Strelka2 and `snpeff`.

```bash
--tools mutect2,strelka,snpeff
```

**Whole-exome (WES) data?** Exome mode is off unless `--wes` is given, since its default is false. The flag requires `--intervals`, which points to a BED file of the targeted regions.

```bash
nextflow run nf-core/sarek -r 3.7.1 -profile docker \
    --input samplesheet.csv --outdir results --genome GRCh38 \
    --wes --intervals /path/to/targets.bed \
    --tools haplotypecaller,snpeff
```

**A cohort to be called together?** Joint germline calling is requested with `--joint_germline`, another parameter that defaults to false. The reference gives this mode as a pair of flags only.

```bash
--tools haplotypecaller --joint_germline
```

Of the four modes, three name `haplotypecaller`: single-sample germline, exome and joint germline. Only the somatic mode names `mutect2` and `strelka`, and only the exome mode calls for a second input file, the BED file, beside the samplesheet.